An app that uses Zoom's Probe SDK for diagnostics may want to configure where the runtime files load from, which domain is probed, and the probe duration and connect timeout. For these settings, the probe-sdk skill reference in the partner-built Zoom plugin for Claude (anthropics/knowledge-work-plugins) describes five `.env` keys. All are optional conventions at the app level, not SDK requirements:

```
PROBE_JS_URL
PROBE_WASM_URL
PROBE_DOMAIN
PROBE_DURATION_MS
PROBE_CONNECT_TIMEOUT_MS
```